Chiara, a student building her first agent, wants to give it a search ability of her own making and needs a minimal working definition to start from.

The TypeScript Agent SDK defines a custom tool with `tool()`, imported from `@anthropic-ai/claude-agent-sdk`, together with `z` from `zod` for the input schema:

```typescript
import { tool } from "@anthropic-ai/claude-agent-sdk";
import { z } from "zod";

const searchTool = tool(
  "search",
  "Search the web",
  { query: z.string() },
  async ({ query }) => {
    return { content: [{ type: "text", text: `Results for: ${query}` }] };
  },
  { annotations: { readOnlyHint: true, openWorldHint: true } }
);
```

The arguments are the name, the description, the input shape, the async handler and the optional extras. The handler returns a `content` array holding a text item, and Chiara will swap its placeholder string for real results. The two annotations hint that the tool changes nothing and interacts with external entities.